`initial_events` is a required list on the `anthropic_beta_deployment` resource in the Anthropic Terraform provider. It holds the events sent to each session immediately after creation, at least 1 and at most 50. Its schema offers three event attributes, each optional: `system_message`, `user_define_outcome` and `user_message`.

```terraform
initial_events = [
  {
    user_message = {
      content = [
        { text = { text = "Compile yesterday's orders into report.md." } },
      ]
    }
  },
]
```